A market research agent crawls competitor websites for several minutes. To seem helpful, its developer wants the immediate reply to the crawl request to include the first scraped paragraphs and a partial price table.

Async tools on the Claude API call for something leaner. The immediate reply is the call's first running result, a `tool_result` with `"status": "running"`, and it should be short. Content that reads like a final outcome can lead Claude to treat the call as finished. A line such as "Started job 12. The crawl is still running." is enough.

The price table is the work's output, so it belongs in late results, the `tool_result` blocks sent afterward for the same call. The scraped paragraphs are text from sources outside the developer's control, which should be left out of that first result. A model that supports async tools is required.